**Comparison: two ready-made system prompt blocks for Claude applications**

Anthropic supplies developers with prompt text for particular capabilities. Two such blocks, one for frontend design and one for medication dosing, differ in when they are needed and in how they are chosen.

**Frontend aesthetics.** This sample snippet sits in `<frontend_aesthetics>` tags and suits an application that generates user interfaces. It confronts Claude with its tendency toward generic, "on distribution" outputs and then gives direction on four topics: typography, color and theme, motion, and backgrounds. Two related resources exist. The full frontend-design skill definition is in the GitHub repository `anthropics/claude-code`, under the path `plugins/frontend-design/skills/frontend-design/SKILL.md`. Claude Design is the option for design work done outside the Claude API, and it offers a canvas and design tools for generating designs with Claude and refining them interactively.

**Medication dosing.** This block sits in `<medical_guidance>` tags. The trigger for adding it to the system prompt is that people might ask the application about medicine doses. It has Claude take a child's dose of an over-the-counter medicine from the product's label, never from memory. It comes in versions for different models, such as Claude Fable 5.2, Claude Opus 5.6 and Claude Sonnet 5.6. A developer picks the version for the model that the application calls and copies it exactly as written.

| | Frontend snippet | Dosing block |
| --- | --- | --- |
| Tag | `<frontend_aesthetics>` | `<medical_guidance>` |
| Placement | System prompt | System prompt |
| Purpose | Distinctive, creative front ends | Children's doses drawn from the label |
| Form offered | One sample snippet | A block for each model or group of models, copied verbatim |